An invoicing assistant for freelancers is meant to show a friendly sentence before it creates an invoice. The developer runs Claude Opus 5, requires a call with `tool_choice={"type": "any"}`, and tells Claude in the prompt to explain itself first. The sentence never appears, and he suspects a parsing bug.

His parser is fine. Under forced tool use in the Claude API (`tool_choice` type `any` or `tool`), the response opens with the `tool_use` block. Claude Opus 5 writes no explanation ahead of it, even on request. It skips thinking too, so no `thinking` block is present. Anthropic's testing suggests the missing explanation doesn't reduce performance. If the product needs that sentence, he can set `tool_choice` to `auto`, which lets Claude think or explain before calling, and then check for a `tool_use` block because a call is no longer guaranteed.